**A Claude marketplace plugin for deal diligence and board paperwork**

M&A (mergers and acquisitions) diligence at scale, disclosure schedules, closing checklists, board consents and minutes, and entity compliance deadlines are all handled by one plugin in the Claude marketplace. By its listing's account, the diligence comes with cited tabular review, the consents and minutes are drafted in house format, and the deadlines are tracked across jurisdictions. That plugin is Corporate Legal, found at claude.com/marketplace/plugins/corporate-legal.